A contributor looking for places in Anthropic's Go SDK that regeneration leaves untouched has two directories to choose from. Although most of the library is generated code, the generator never changes what sits in `lib/` or in `examples/`. For the second of these, the contributing guide of the Anthropic SDK for Go (repository anthropics/anthropic-sdk-go) explicitly allows editing existing files and adding new ones freely.